**Our Claude apps gateway is up and serving. How do I get everyone's Claude Code to use it, and will people who already have an API key just carry on as before?**

Deliver three values to every developer's machine through managed settings: `forceLoginMethod`, `forceLoginGatewayUrl`, and `parentSettingsBehavior: "merge"`. You can distribute them with your MDM (device management) tool or write the `managed-settings.json` file for each operating system directly.

People won't carry on as before. After these settings land, Claude Code no longer accepts a leftover API key or a claude.ai login as a sign-in. Schedule the push together with your sign-in instructions, so that developers know how to sign in through the gateway when their old credential stops counting.